A finance analyst tracks what an engineering team spends on Claude Code. The team's workspace is a data-residency workspace that uses US-only inference, and she has been multiplying the tool's cost figures by hand in a spreadsheet to account for the higher rate.

That extra step became unnecessary with Claude Code 2.1.239 (August 21, 2026). The release changed cost estimates to include the 1.1× US-only-inference premium for data-residency workspaces. Three places picked up the change: the `/cost` command, the status line, and the `--max-budget-usd` flag.

On 2.1.239 or later, she can read the `/cost` figure as already containing the 1.1× factor, and multiplying it again would count the premium twice. Running `claude --version` shows which version an engineer has installed.